An empty feed puzzles the engineer behind a museum's audio-tour script generator. Weeks ago she pointed the tool's Claude Platform workspace at the museum's own bucket, and she expected a log entry whenever anyone at Anthropic touched the objects in it. None has appeared.

The log she has in mind is Access Transparency. It records access to your data by Anthropic personnel, for everything that the feature covers. On Claude Platform (the Claude API, set up in the Claude Console), it has no record for data in customer-owned storage, the bucket that Enterprise Frontier Safeguards (EFS, in beta) requires. Waiting longer won't produce entries for that bucket.

For data that Access Transparency does cover, recording begins within 2 hours after it turns on, and each event reaches the Activity Feed within 2 business days of the access it records.